To use automatic caching on Claude Platform, a request carries one top-level `cache_control` field. The cache breakpoint is then placed on the last cacheable block, and it moves forward as the conversation grows. This is one form of prompt caching, the reuse of a cached prompt prefix from a recent request. The other form, explicit cache breakpoints, puts `cache_control` on individual content blocks to choose exactly what is cached.